# Decision guide: which Claude Tag federated connection type to use

Federated agent access lets Claude Tag's agent identity reach your systems from Slack channels with a signed identity token. It has four connection types, and the destination usually settles the choice.

**Should Claude call AWS APIs?** Use **AWS role**. AWS receives the token through an IAM OIDC identity provider and hands back temporary credentials for a role. That role's trust policy names Anthropic's issuer and your organization, and you govern the role with IAM.

**Should Claude call Google Cloud APIs?** Use **Google Cloud identity**. A workload identity pool accepts the token, and Google issues an access token for the federated identity. If you name a service account, the identity acts as that account. IAM governs the identity.

**Are your APIs already behind your own OAuth 2.0 server?** Use **Authorization server** if you would rather issue that server's tokens than operate a gateway. The server takes the identity token as a JWT bearer grant (RFC 7523) and answers with an access token for your APIs.

**Do you want a single entry point in front of internal APIs?** Use **Gateway**. This is a service you run. It verifies the token, maps the agent to permissions, and passes the request on to internal systems using credentials that you hold. The sample gateway at https://github.com/anthropics/claude-tag-wif-gateway-sample is a starting point.

| Need | Type | What accepts the token |
| :- | :- | :- |
| AWS APIs | AWS role | AWS |
| Google Cloud APIs | Google Cloud identity | Google Cloud |
| APIs behind your OAuth server | Authorization server | Your OAuth 2.0 server |
| One front door for internal APIs | Gateway | A service you run |

Whichever type you pick, the system on your side decides what the agent is allowed to do in your systems.